Doing the requested work and stopping there is how Claude Opus 4.7 behaves at lower token-spending settings. A developer who moves a `low` or `medium` workload over from Claude Opus 4.6 should expect this narrower scoping, since those two levels are where the models differ most. The cause is stricter adherence to the effort parameter, which the Messages API takes as `output_config.effort`: Claude Opus 4.7 follows the level it is given more strictly than Claude Opus 4.6.